**Q: I'm new to this. Which jobs have engineers typically given to AI, and which have they held on to?**

According to Anthropic's 2026 Agentic Coding Trends Report, engineers historically tended to delegate two kinds of task. The first was work that is easily verifiable, where they "can relatively easily sniff-check on correctness." The second was low-stakes work, such as a quick script to track down a bug. The more conceptually difficult or design-dependent a task was, the more likely engineers were to keep it for themselves or work through it collaboratively with AI instead of handing it off entirely. The report cautions that this pattern is shifting quickly as models improve.